**One contractor, three tasks**

Sofia handles access for a small publishing company. A contractor named Wen belongs to the company's editorial workspace on the Claude API. Over the coming months Sofia needs to look up Wen's membership, change it, and finally remove it when the contract ends.

All three operations address one member at the same path, with a different HTTP method for each:

```
GET    /v1/organizations/workspaces/{workspace_id}/members/{user_id}
POST   /v1/organizations/workspaces/{workspace_id}/members/{user_id}
DELETE /v1/organizations/workspaces/{workspace_id}/members/{user_id}
```

`GET` is Get Workspace Member and retrieves the member. `POST` is Update Workspace Member and changes the member. `DELETE` is Delete Workspace Member and deletes the member. Sofia puts the editorial workspace's ID in `{workspace_id}` and Wen's user ID in `{user_id}`. The update is done with `POST`, the same method the Workspaces endpoints use for updating a workspace itself.